**At what moment does a call become async?**

*I'm wiring a slow build tool into the Claude Messages API. Does Claude choose async mode when it makes the call, or do I?*

You do, with your first answer. The `tool_result` in the `user` message directly after Claude's `tool_use` block is the call's first result. When that block has `status: "running"`, the call is an async call. When it lacks that status, it is a final result, so the call has ended like any ordinary tool call.

The choice is therefore made per call, in your application. It is available only for custom tools that the request defines, you must also declare the wait tool in `tools`, and the model must be Claude Opus 4.8 or newer. No beta header is involved.